**Aren't all the AWS routes to Claude identical for computer use?**

*I saw Mythos 5.1 listed for Amazon Bedrock, so I figured Claude Platform on AWS has it too.*

The lists differ. Claude Platform on AWS names no Claude Mythos model for the computer use tool, the feature that lets Claude operate a desktop through screenshots, mouse, and keyboard.

Through the Messages API on Claude Platform on AWS, the tool is available for eleven models: Claude Fable 5.2, Fable 5.1, Fable 5, Opus 5.6, Opus 5.5, Opus 5, Opus 4.8, Sonnet 5.6, Sonnet 5.5, Sonnet 5, and Haiku 5.5. Beta support there covers Claude Opus 4.7, Opus 4.6, Opus 4.5, Sonnet 4.6, and Haiku 4.5, all of which require a beta header.